A real-estate agent making a listing video has to decide between a few aspect ratios and doesn't want to type out a paragraph comparing them. When a confirmation gate is a choice between alternatives, such as model, style, aspect ratio or regenerate versus proceed, the QuickDesign skill (anthropics/claude-plugins-community) tells Claude to call the `AskUserQuestion` tool instead of asking in prose. She gets a clickable picker showing each option's tradeoff at a glance, and the answer comes back in a structured envelope that Claude can route from. Free-form replies are reserved for open-ended approval, such as "does this banana edit look right?"

Following the tool's own convention, a recommended option goes first with `(Recommended)` appended to its label, as in `"1080p (Recommended)"`. The skill says that skipping the suffix loses the nudge away from low-quality choices.